Paxton Legal Research is open to existing Paxton customers through the account they already have: they connect it to Claude and sign in with their Paxton account. Paxton states that MCP (Model Context Protocol) is included without a separate MCP fee. The connection uses the customer's existing account and existing organization access.